# Worked example: a routing alias in Claude Desktop that compacts too early

An administrator exposes a routing alias named `team-default` through an LLM gateway. It appears in `inferenceModels` without `behavesAs`, and the model behind it accepts 1M-token requests. Users report that long conversations get compacted, meaning summarized and continued from the summary, at around 200K tokens.

**What the session knows.** Through a gateway, Claude Desktop cannot learn the true context window from the provider. It infers one from the model ID and the model picker entry in use.

**What it infers here.** Users picked the standard entry. On that entry, 1M tokens is assumed only for a model recognized as having a native 1M context window. Every other ID lacking `behavesAs`, recognized or not, gets 200K. (Before Claude Desktop 2.19675.0, the standard entry means 200K for all models.) Since `team-default` is unrecognized, the session compacts near 200K although the provider could take more.

**A second symptom.** One user sees `Prompt is too long`. The summary request failed, which ended the turn. The session never sent the gateway a request for Claude's reply, even though the provider would have accepted it.

**The remedy.** Because the underlying model handles 1M-token requests, the administrator follows the steps for using the 1M context window for this ID, beginning by declaring the larger window. The assumption changes with the picker entry: on the **1M context window** entry, or on the single entry produced by `prefer1m` or `modelPrefer1mContext`, a session assumes 1M tokens for any model ID, including an alias such as `team-default`.